**How can I tell if prompt caching is actually working in my Claude Code mod?**

Read the `usage` object on the result of `$.model.complete`, the mods API call that sends your own prompt to a model. Two fields matter. `usage.cache_creation_input_tokens` counts the tokens that the call wrote to the cache, and `usage.cache_read_input_tokens` counts the tokens that it read from the cache.

```javascript
const r = await $.model.complete({
  model: 'haiku',
  prompt: [{ text: RULES, cache: true }, { text: e.args }],
})
$.ui.log('wrote ' + r.usage.cache_creation_input_tokens +
  ', read ' + r.usage.cache_read_input_tokens)
```

`RULES` is a long string of your own, and `cache: true` sets the cache breakpoint (arrays of blocks require Claude Code v2.1.292 or later). When caching works, the first call writes tokens, and later calls within the TTL, the cache entry's lifetime, read them.